A yearbook publisher submits photo-caption requests to Claude in bulk on March 1. The layout team will not need captions until April, so the developer plans to leave the output where it is and download it then.

That plan runs past a deadline in the Message Batches API. Results stay available for 29 days, and the count starts at the batch's creation, not at its completion. A batch created on March 1 cannot be left until April.

Two more figures shape the schedule. Most batches complete within 1 hour, and the maximum is 24 hours. A batch that takes the full day has therefore used one of its 29 days already. The safer design for the publisher's Python job is to poll until `processing_status` is `"ended"`, iterate `client.messages.batches.results(message_batch.id)` right away, and save the captions in the publisher's own database.